**Hi, first Skill here! I keep seeing `- [ ]` lists inside other people's Agent Skills. What are those for, and does mine need one?**

Those are progress checklists, intended for particularly complex workflows. The Skill supplies a list of `- [ ] Step N: ...` items plus a line telling Claude to copy it. Claude puts the list in its response and checks items off as the work advances:

````markdown
Copy this checklist and track your progress:

```
Research Progress:
- [ ] Step 1: Read all source documents
- [ ] Step 2: Identify key themes
- [ ] Step 3: Cross-reference claims
- [ ] Step 4: Create structured summary
- [ ] Step 5: Verify citations
```
````

Both sides benefit, since you and Claude can each track where a multistep workflow stands. Add one if your Skill's process is complex enough to need that tracking.